"Transactional Email & Deliverability - Automations.app" is a plugin listed in the Claude marketplace on claude.com. It provides 8 skills for building transactional emails, and its listing names three kinds of sites that it serves: ecommerce, SaaS, and service websites. Receipts and password resets are among the transactional emails that the listing gives as examples.